During intake for a new engagement, a supervising attorney picked a stricter handling level than usual, and she now asks where the reason should be written down. In Anthropic's claude-for-legal product-legal plugin, the matter-workspace skill gives each matter one of three confidentiality levels: standard, heightened or clean-team. The explanation goes in the last section of the `matter.md` template:

```markdown
## Notes on confidentiality

[If heightened or clean-team, describe why. Who may see matter files. Whether cross-matter context is permissible even if globally on.]
```

For a heightened or clean-team matter, the note records three things: why the matter has that level, who may see its files, and whether cross-matter context is permissible. The last point refers to the `Cross-matter context:` flag in the practice-level CLAUDE.md, which is a global setting. The note states this matter's position even if that flag is on.